**What to tell the person who manages your SSH host**

Someone investigating your failed Claude Desktop SSH session may not be able to tell from the logs which machine was involved, since the host's name may be absent. Give the remote machine's manager two details: the host that failed and the time of the failure. Along with them, send the zip file of logs from your Downloads folder, created through **Help > Troubleshooting**. Read its contents beforehand, because environment details such as names may be inside.